A systems administrator supports a data science group that works on Linux workstations. The Macs and Windows laptops already reach Claude for Government through profiles, and he needs the equivalent for Claude Desktop on Linux.

He places a JSON file at `/etc/claude-desktop/managed-settings.json` with these keys at the top level, using native JSON types and his agency's host:

```json
{
  "bootstrapUrl": "https://<claude-for-government-host>/gateway-api/user/bootstrap",
  "disableDeploymentModeChooser": true
}
```

The first key points the app at Claude for Government, and the second hides the claude.ai sign-in option. A third key, `"deploymentMode": "3p"`, keeps the app on Claude for Government, but he adds it only once the device runs Claude Desktop 4.16336.0 or later. Earlier versions treat a key they don't recognize in this file as an error, so he checks each workstation's version first.